**CI runner setup for `claude plugin eval`**

`claude plugin eval`, the Claude Code command that scores a plugin against test cases, needs two things on a CI runner. The first is an installation of Claude Code, v2.1.269 or later. The second is credentials in the environment, such as `ANTHROPIC_API_KEY` or your cloud provider's variables. Eval runs and judge-scored graders call the model with those credentials, so they count against your plan's usage limits or your API bill.